A webpage that an agent fetches does not speak for you in the Claude Managed Agents beta, and neither does a tool result, an MCP server's response, or a message passed between session threads. Those items are still readable session content and may sway a subsequent evaluation. What the `auto` permission policy treats as your intent is the content of `user.message` events. That content can turn a would-be denial into an allowed call, except for calls that the server rates high-risk regardless of the requester.